**Do I need to write "check your notes first" into my system prompt for the memory tool to work?**

You don't have to write it yourself. With the `memory_20250818` tool, the Claude API automatically injects a system prompt that sets up the memory-checking protocol. The core instruction is to always view the memory directory before doing anything else. In the Claude Cookbook's research agent run, the first action of the session is a `view` of `/memories`, ahead of any searching or reading. Since the tool is client-side, your handler needs to answer that call even when nothing has been saved yet; the Cookbook's Python sample reports an empty directory in that case.